`path_prefix`, a parameter for listing memories in a Claude Managed Agents memory store (`GET /v1/memory_stores/{memory_store_id}/memories`), got stricter rules under the `agent-memory-2026-07-22` beta header introduced on July 2, 2026. Its value had to end with `/`, and it matched whole path segments where it had previously matched a substring. The same header narrowed the `depth` parameter: `0`, `1`, or leaving it out were accepted, and any other value returned a `400` error.